**Briefing: the two parts of the Dynatrace plugin for Claude Code**

*What it is.* A plugin in the Claude marketplace that links Claude Code with a Dynatrace environment. It pairs skills with an MCP server.

*Part one: the skills.* The Dynatrace observability skills cover five areas:

1. DQL query patterns
2. Application and infrastructure monitoring
3. Log analysis
4. Problem investigation
5. Incident response workflows

*Part two: the Dynatrace MCP server.* This component provides live platform access. The listing presents it as working alongside the skills, and the combination means a user can query the environment while staying inside Claude Code.

*How the parts differ.* The skills are described by topic, as patterns and workflows for observability work. The server is described by its function, which is access to the live Dynatrace platform.

*What arrives in the session.* Once connected, the plugin pulls in real data: root cause details, logs, metrics, traces, and profiling of CPU and memory. Log analysis appears among the skill areas, and logs appear among the data types, so the plugin offers both a skill for that work and the material it applies to. Problem investigation and root cause details are paired in a similar way.